**What comes back after creating a Claude API service account**

A successful call to the beta endpoint `POST /v1/organizations/service_accounts` answers with status 200 and a JSON description of the new non-human identity. In the sample response, `id` is `svac_01SDCCSbTxrXDpWc1phhtcfK` and `type` is `"service_account"`. The fields `name`, `description` and `organization_role` match the names of the request's body parameters. Three pairs combine a timestamp with an actor ID: `created_at` and `created_by_actor_id`, `updated_at` and `updated_by_actor_id`, `archived_at` and `archived_by_actor_id`. The Claude API names this object `BetaServiceAccount`.